A contractor moves a client's filtering proxy from a compiled binary to Node. His launcher still connects the proxy to its policy process with two pipes, one for each direction, and now start-up fails with exit code 2:

```
decider unavailable: write error: read ENOTCONN
```

This is documented behaviour of `srt-proxy`, the standalone HTTP proxy of Anthropic's Sandbox Runtime (srt). The policy process is the decider, which rules on every request. Under Node, the two-stream form of the decider connection, `--decider-in` with `--decider-out`, fails at start on pipes, whether anonymous or named. Bun and the compiled binary take pipes in either form, which is why his setup worked before.

There are two fixes: hand Node a socket pair, or use the single-descriptor `--decider-fd` form.

```sh
srt-proxy --lifeline-fd 3 --listen-fd 4 --decider-fd 5 --ca-fd 6
```